**Q: I thought vouching for a customer's EFS eligibility was its own step after making their profile. I can't find that step.**

The two happen in one call. When a platform on Amazon Bedrock creates the user profile for Enterprise Frontier Safeguards (EFS), the request also attests that the end customer is on Anthropic's eligibility list. With the Python SDK's beta method:

```python
profile = client.beta.user_profiles.create(
    name="Example Co",
    policy_attestations={
        "efs_edc_20261119": {
            "type": "list",
            "eligibility_list_id": "elst_011CZkZEw1jJdr7oATSiWoB2",
        },
    },
    betas=["platform-efs-attestation-2026-11-05"],
)
print(profile.id)
```

Set `eligibility_list_id` to the ID of the list in which you found the customer. Store the returned profile ID, which starts with `uprof_`. Creation isn't approval, so hold the remaining onboarding steps until Anthropic has approved the profile.